# Worked example: mapping a nested skill to MCP resources

SEP-2640, the MCP Skills Extension (created 2026-04-23, status Final; consult the current MCP specification for later changes), lets one Agent Skill contain another: a `SKILL.md` MAY appear in a descendant directory. Suppose a server files its `refunds` skill under `acme/billing` and adds a second skill inside it:

```
refunds/
  SKILL.md
  examples/email.md
  partial-refunds/
    SKILL.md
```

URIs follow `skill://<skill-path>/<file-path>`. The skill path is one or more `/`-separated segments, of any depth, that locate the directory. The file path is relative to the skill root.

```
skill://acme/billing/refunds/SKILL.md
skill://acme/billing/refunds/examples/email.md
skill://acme/billing/refunds/partial-refunds/SKILL.md
```

For the outer skill, the name is `refunds` and `acme/billing` is the organizational prefix, the leading segments a server MAY arrange by domain, team, version or another axis. The inner skill obeys the same rules as any skill. Its directory name, `partial-refunds`, is its `name`, and the enclosing path `acme/billing/refunds` becomes its prefix.

Both `SKILL.md` resources SHOULD have `mimeType` set to `text/markdown`, each with `name` and `description` taken from its own YAML frontmatter. Other files use a `mimeType` fitting their content.

When the server lists both skills, `skills/list` returns two ordinary entries side by side (other fields omitted):

```json
[
  { "uri": "skill://acme/billing/refunds/SKILL.md" },
  { "uri": "skill://acme/billing/refunds/partial-refunds/SKILL.md" }
]
```

No field marks the second entry as nested. The URIs merely share a path prefix. The server could also publish the inner skill by explicit reference.

While an agent works through `refunds`, the `partial-refunds` directory counts as supporting content. Reading its `SKILL.md` that way yields plain markdown, and the host MUST NOT act on that frontmatter.